Arriving at her desk, a front-end developer finds that an experiment she had abandoned picked itself up overnight and used part of her fresh allowance. She would rather decide herself what resumes.

In Claude Desktop on 3P, version 20.10192.0 or later, a local or SSH Code session stopped by the `inferenceMaxTokensPerWindow` token budget can continue automatically when the next window starts. She prevents this by clearing **Auto-continue when limits reset** on the card that reports the limit. The choice covers all of her Code sessions on that device, until she selects the checkbox again.

An administrator who wants the checkbox to start out cleared for everyone sets `autoContinueAtUsageLimit` to `false`. That key belongs in Claude Code managed settings on users' devices.